Speaking at a local coding meetup about her birdsong-trivia bot, a developer prepares a slide of quick facts on the Claude feature behind its "how I worked it out" view. A co-presenter suggests a plain check mark on the data-retention line.

The view uses streaming thinking summaries on Claude Platform: the request sets `display` to `"summarized"` inside the `thinking` parameter, and the bot shows a summary of Claude's thinking before the answer. This feature is eligible for zero data retention, abbreviated ZDR. The eligibility has one qualification: restrictions apply to Covered Models.

A check mark alone would drop that qualification. The accurate wording for the slide is "ZDR eligible; restrictions apply to Covered Models," and anyone reusing the bot should check whether their chosen model is a Covered Model.